For competitor ad research in QuickDesign's Spy Brands library, registering a new brand on demand maps to `quickdesign_spy_add_brand`, and the trending feed maps to `quickdesign_spy_trending_ads`. Top performing ads across the library come from `quickdesign_spy_best_ads`, one brand's ads from `quickdesign_spy_get_brand_ads`, and a single brand looked up by id from `quickdesign_spy_get_brand`. All five cost 0 and carry the "(Phase 2)" label in the MCP tool table of the quickdesign skill.